An engineer inherited a phone agent that a former colleague set up on Retell. Her team wants to try it on a different platform, and she would like to avoid retyping every setting by hand.

The Speko plugin for Claude can do the conversion. Speko's marketplace listing says Claude can turn a config from Vapi, Retell, LiveKit or Pipecat into a Speko draft. A config is the set of settings that defines the agent on its original platform, and the result on Speko is a draft agent. With Speko connected, she gives Claude the Retell config and asks it to make a Speko draft from it. A teammate whose agent was built on Pipecat, Vapi or LiveKit could make the same request.